**Ultipa plugin for Claude: which tools look up instances and available options?**

Ultipa's Model Context Protocol (MCP) server for Claude has seven tools of that kind. Four concern instances you have or had: `list_instances` and `list_deleted_instances` enumerate them, while `get_instance` and `get_instance_credentials` fetch a single instance and its credentials. The other three describe what is on offer: `list_regions` for regions, `list_instance_sizes` for sizes, and `get_latest_version` for the newest version. Together they sit beside the server's tools for creating and operating Ultipa instances.